**Q: I'd like to restrict our webhook gateway to the MCP server's IP addresses. Where do I find them, and am I exposed if there aren't stable ones?**

Under SEP-3415 (the MCP Events extension, created 2026-10-05), a server MAY publish its egress ranges on its Server Card as an array of CIDR strings. Look for the `egressIpRanges` member of `remotes[].extensionsInfo["io.modelcontextprotocol/events"].webhooks`. That location depends on ext-server-card#55, which adds the `extensionsInfo` map to Server Card remotes. Servers that publish no Server Card SHOULD document their ranges out of band.

Source IP allowlisting is defence in depth and not the security boundary. A gateway that cannot obtain stable ranges, as with serverless or dynamic NAT, relies on the HMAC signature alone, which is sufficient.